**When a whole namespace shares one Anthropic identity**

Some EKS namespaces contain only workloads that are all meant to act as the same Anthropic service account when calling the Claude API. That is the one situation in which a namespace-wide federation rule is appropriate. If even one Kubernetes service account there should be excluded or mapped elsewhere, keep the exact name, such as `system:serviceaccount:inference:inference-worker`. When the condition does hold, the Workload Identity Federation rule expresses it by ending `subject_prefix` in `*`, as in `system:serviceaccount:inference:*`, which makes it a prefix match.